A custom widget in Claude for iOS, which Claude makes in a chat and which is in beta on the Pro, Max, and Ultra plans, can be allowed to use outside websites or the user's location. To take back either kind of access, the user deletes the widget. Turning off location for Claude in iOS Settings stops new location readings.